**Practice problems on Claude model and platform availability, with solutions**

**Problem 1.** In May 2026, a developer sent a 350k-token book manuscript to Claude Sonnet 4.5 with the beta header `context-1m-2025-08-07`. What happened?

*Solution.* The request returned an error. The 1M token context window beta had been retired for Claude Sonnet 4.5 and Claude Sonnet 4 on April 30, 2026. The header was left without effect, and 350k tokens exceeds the standard 200k-token window. Migrating to Claude Sonnet 4.6 or Claude Opus 4.6 provided 1M tokens of context at standard pricing, with no beta header needed.

**Problem 2.** A script called `claude-3-haiku-20240307` on April 22, 2026, with a ten-word prompt. Did the short prompt succeed?

*Solution.* It failed. Claude Haiku 3 was retired on April 20, 2026, and all requests to it returned an error after that. Anthropic recommended Claude Haiku 4.5 as the upgrade.

**Problem 3.** An Amazon Bedrock customer opened the Bedrock console on April 16, 2026. Which Claude models were announced as self-serve, and where?

*Solution.* Claude in Amazon Bedrock opened to all Bedrock customers that day. Claude Opus 4.7 and Claude Haiku 4.5 were self-serve in 27 AWS regions, through both global and regional endpoints.

**Problem 4.** A team wanted the Files API, code execution, and Agent Skills through native AWS endpoints. Which offering listed all three at launch?

*Solution.* Claude Platform on AWS listed them on May 11, 2026. Its launch also covered the full Messages API, the Message Batches API, Claude Managed Agents, and tool use.